Apps built for iOS or Android, or with React Native, Expo or Flutter, can have their sign-up, password resets, magic links and email verification codes tested against disposable inboxes. One method for running such a test is to drive the iOS Simulator. This work is done by a skill in the Claude marketplace plugin Proxy Mail QA, and the skill's name is `mobile-sign-up-testing`.